**Q: My agent ran `sed -i` on a config file. I called `rewindFiles()` afterwards and the edit is still there. Is this a bug?**

No, that's a known limitation of file checkpointing in the Claude Agent SDK. Checkpointing backs up files before the Write, Edit, or NotebookEdit tools modify them, and a rewind restores those backups. Rewinding doesn't undo a change made by a Bash command such as `sed -i`.

There is one exception: files that the main conversation had already edited with a tool such as Write or Edit. For those files, the rewind also undoes what the Bash command did. A config file that only Bash touched keeps its changes after `rewindFiles()` (TypeScript) or `rewind_files()` (Python).